**Q: We'd like our Claude Code plugin to talk to a hosted cloud service over MCP. I figure we'll need to write the OAuth flow and store tokens ourselves?**

Not with an SSE server. SSE (Server-Sent Events) is the Model Context Protocol (MCP) server type that the mcp-integration skill in Anthropic's plugin-dev toolkit calls best for cloud services. OAuth flows are handled automatically, the user is prompted on first use, and Claude Code manages the tokens.

The configuration takes `"type": "sse"` and a `url`, and no local installation is needed:

```json
{
  "hosted-service": {
    "type": "sse",
    "url": "https://mcp.example.com/sse"
  }
}
```

Among the use cases, the skill names official hosted MCP servers such as Asana and GitHub.